**Q: Our network logs show Claude Desktop (3P deployment) hitting `www.google.com` and `gstatic.com`. We don't use Google. What is that?**

Those are most likely icon fetches. Claude Desktop on third-party (3P) loads connector and site icons, and some of those requests go to third-party hosts such as `www.google.com` and `*.gstatic.com` instead of to Anthropic.

Setting the managed-configuration key `disableNonessentialServices` to `true` turns them off. The key covers more than icons, though: it also turns off the sandboxed iframe pages that render artifact previews and MCP App widgets. Consider whether your users rely on those previews and widgets before you set it.